**Parent folder fields on folder move activities**

`parent_claude_artifact_folder_id` and `previous_parent_claude_artifact_folder_id` are fields of the `claude_artifact_folder_moved` activity in the Claude Compliance API activity feed (`GET /v1/compliance/activities`). Both hold "cfld_..." tagged IDs. The first names the folder that directly contained the moved folder after the move, and it is absent when the moved folder was left in no other folder. The second names the folder that directly contained it before the move, and it is absent when the moved folder was in no other folder or when that could not be determined.